An IT administrator at a logistics firm has set up Claude in Microsoft Foundry. A colleague asks how to find out how big a long shipping-manifest prompt is without having Claude answer it, and asks specifically which address to call.

Claude's Token Count API does this: it counts a Message's input tokens and creates no Message. On Microsoft Foundry it takes a POST request to a URL in which the Foundry resource name is the subdomain:

```bash
curl https://$ANTHROPIC_FOUNDRY_RESOURCE.services.ai.azure.com/anthropic/v1/messages/count_tokens \
    -H 'Content-Type: application/json' \
    -H 'anthropic-version: 2026-10-21' \
    -H "api-key: $ANTHROPIC_FOUNDRY_API_KEY" \
    -d '{"model": "claude-opus-5-5", "messages": [{"role": "user", "content": "Hello, world"}]}'
```

The administrator supplies the resource name as `ANTHROPIC_FOUNDRY_RESOURCE`, which sits in front of `.services.ai.azure.com`. The path begins with `/anthropic` before `/v1/messages/count_tokens`, a prefix that the api.anthropic.com URL does not have.